A museum's web developer, Aiko, sends exhibit captions to Claude in bulk for rewriting. She wants a one-line tally of how many went through and how many failed, and she is puzzled that her success count stays at zero while the job runs.

The Message Batches API keeps this tally in each batch's `request_counts`. In the Claude Cookbook's tutorial of October 8, 2024, it holds five counters: `canceled`, `errored`, `expired`, `processing` and `succeeded`. The tutorial's four-request batch showed `processing=4, succeeded=0` on every poll while it was `'in_progress'`, then `processing=0, succeeded=4` once it had ended. A zero during processing matches that example, so Aiko should read her final tally after `processing_status` becomes `'ended'`. The code uses the Python SDK's beta namespace.

```python
import anthropic

client = anthropic.Anthropic()
counts = client.beta.messages.batches.retrieve(batch_id).request_counts
print(counts.succeeded, counts.errored, counts.processing,
      counts.canceled, counts.expired)
```